Before approving a connection between his company's Claude Console organization and an analytics vendor's app, a controller named Samuel asks the vendor a plain question: which pot of money will the charges come from?

The vendor offers linked billing (beta), which lets Anthropic bill Samuel's organization directly for the requests that the vendor marks as customer-paid. Four things can pay for that linked usage:

- Credit the customer purchased, which is its prepaid balance
- The customer's invoice, if it's billed monthly
- Billing corrections from Anthropic
- Credits written into the customer's agreement

If Samuel's company is billed monthly, linked usage can go on that invoice, and credits in its agreement can also pay. Some promotional credits can't be used, and Anthropic may update the list as its credit programs change.